**Agent view notifications**

Agent view, Claude Code's research-preview screen for background sessions (`claude agents`), sends notifications while it is open. They go through the terminal notification channel you have configured, and three events trigger them for a local background session: it starts needing your input, it finishes, or it fails. Sessions that run on a schedule, `/loop` sessions among them, are an exception and notify only when they need your input.